**Q: How do I get a skill to check and fix its own draft without looping forever?**

Use iterative refinement, Pattern 3 in Anthropic's "The Complete Guide to Building Skills for Claude," intended for cases where output quality improves with iteration. Its key techniques are explicit quality criteria, iterative improvement, validation scripts, and knowing when to stop iterating.

The guide's report-generation example begins with an initial draft. A quality check follows, running the example validation script `scripts/check_report.py` and identifying missing sections, inconsistent formatting and data validation errors. Then comes the loop:

```markdown
### Refinement Loop
1. Address each identified issue
2. Regenerate affected sections
3. Re-validate
4. Repeat until quality threshold met
```

The quality threshold is the stopping condition. Finalization then applies final formatting, generates a summary and saves the final version.